A public library's cataloging assistant enforces a hard rule in code: the system prompt, tools and earlier messages must be identical on every request, whichever Claude model answers. The developer asks whether the rule can ever be wrong.

It is right almost always. On models with preserved thinking, such as Claude Sonnet 5.6, each thinking block (reasoning sent back from an earlier turn) is tied to that content, and a request that changes it fails the prefix check and can get a 400 error.

There is one exception during a model switch: a target model that doesn't accept system messages. The library's code needs a path for that case even if it never picks such a model itself. Any switch can land on one, including a switch made by a router, a fallback after a refusal or a server-side fallback.